**Custom tips while Claude Code is working**

*Question:* Could I make Claude Code show our team's reminders in that spinner line where it normally shows feature hints?

*Answer:* Use `spinnerTipsOverride`. Your tips join the same rotation as the built-in spinner tips, or they can replace the built-in set. The value is an object whose four fields are all optional: `tips`, `tipsFile`, `label`, and `excludeDefault`. With the key unset, which is the default, only the built-in tips appear. A minimal version adds one plain string:

```json
{
  "spinnerTipsOverride": {
    "tips": ["Run /review before opening a PR"]
  }
}
```

None of them show if `spinnerTipsEnabled` is `false`. Project and local settings contribute plain string tips only, a rule that requires Claude Code v2.1.247 or later.